**Q: Before we flip our production config over to `claude-fable-5-2`, which request settings should I audit so we don't wake up to a wall of 400s?**

Search your request builders for two things. The first is forced tool use: Claude Fable 5.2 returns a 400 error when `tool_choice` has type `any` or type `tool`. The second is the group of sampling parameters, `temperature`, `top_p` and `top_k`. Certain values of these also produce a 400 error on Claude Fable 5.2, and Anthropic's advice is to leave all three out of the request. For the details, Claude Platform's Thinking and tool choice page covers the first case, and its Sampling parameters page names the values that get rejected in the second.